Before handing a session to another team, Lucía wants to wipe all the labels she attached to it. She sends an update with `"metadata": null`, checks the session, and finds `owner` and `sprint` still there.

In Claude Managed Agents on Amazon Bedrock (beta), setting the whole `metadata` field to null in Update Session (`POST /anthropic/v1/sessions/{session_id}`) does not clear anything. The service either ignores the null or fails the request with a 400 error and saves nothing, which would also discard any other change in the same request.

Metadata, the session's map of keys to string values, is cleared key by key. Lucía names each existing key and sets it to null:

```json
{
  "metadata": {
    "owner": null,
    "sprint": null
  }
}
```

To leave the metadata alone in a later update, she omits the field rather than nulling it.